"Photo-realistic Instagram/TikTok creator clip aesthetic" is singled out in the QuickDesign skill's avatar reference as a phrase to keep out of avatar edit prompts. The reference, in the quickdesign plugin of anthropics/claude-plugins-community, says the phrase alone causes `nano-banana-2` to regenerate the image instead of editing it, because the model re-renders the picture to match its own idea of a TikTok aesthetic.